**Reported and exempt: a comparison from the anthropic-sdk-go review rules**

`REVIEW.md` in anthropics/anthropic-sdk-go, the Anthropic SDK for Go, names issues to report as "Important" (alongside functional bugs) and issues to leave alone. It does so twice: in the text that a generator writes, and under "This repository's own rules", which covers hand-written code. Edits outside that heading belong in the generator.

Context and concurrency code shows both sides under the repository's own rules.

| Code | Verdict |
|---|---|
| `context.Background()` or `context.TODO()` in a function that has a `ctx` | Important; work that must outlive cancellation uses `context.WithoutCancel(ctx)` |
| `time.Sleep` in non-test code | Important; wait with a timer in a `select` that has `case <-ctx.Done()` |
| A channel send outside a `select` in non-test code | Important; put it in a `select` with `ctx.Done()` |
| A `context.Context` field on a type whose `Next` takes no context, such as `WorkPoller` | Not reported |

Four more exemptions sit under the same heading: an exported `Reset…ForTest` hook, since its name says it is for tests; platform translation or request signing middleware that reads every request; unknown keys dropped by a caller's own `json.Unmarshal` into a param type; and `panic(err)` on a failed call in `examples/`.

The generated exemptions differ in subject. Reviewers don't report missing client-side validation, a missing runtime check of an API response, or a missing runtime type check of input the caller's types cover, and they don't propose one as an idiom or for robustness. Exceptions exist for a value deciding a security or permission question and for reading into an error body that may not be an object, where that read would otherwise throw. What an application can do to its own process, credentials or telemetry also goes unreported.